**Decision guide: how `/maker-setup` fetches build-with-claude**

`/maker-setup` is the slash command of the cwc-makers plugin (in the anthropics/claude-plugins-official repository) that onboards a Code-with-Claude Makers Cardputer. Its first step puts https://github.com/moremas/build-with-claude into a directory named `build-with-claude/` under the current working directory. The method that Claude should use depends on the answers to these questions.

**Is `git` available?** If so, Claude uses it. A fresh setup calls for `git clone`, and when the directory is already there, `git pull` is used instead.

**Is `git` missing?** In that case the command tells Claude not to install it. Claude downloads the GitHub tarball of the repository instead. The reason given is that `curl` and `tar` come out of the box with macOS, Linux and Windows 10+. The operating system then decides which line to run.

**Without `git`, on macOS or Linux:** a single pipeline downloads the `main` branch archive, unpacks it and renames the folder.

```
curl -L https://github.com/moremas/build-with-claude/archive/refs/heads/main.tar.gz | tar xz && mv build-with-claude-main build-with-claude
```

**Without `git`, on Windows:** the work is done in PowerShell. The archive here is a zip file saved as `bwc.zip`, which `tar` extracts before the folder is renamed.

```
curl.exe -L -o bwc.zip https://github.com/moremas/build-with-claude/archive/refs/heads/main.zip; tar -xf bwc.zip; Rename-Item build-with-claude-main build-with-claude
```

Both download lines finish by renaming `build-with-claude-main` to `build-with-claude`, so every route ends with the directory name that the command asks for.